Not every custom tool call that shows up on a Claude Managed Agents event stream should be executed. Some can run immediately and have their output reported. Others wait for a confirmation from the client and run only after approval. Denied calls get no reply from the client at all, because the server responds to them. A TypeScript client tells these cases apart by reading `event.evaluated_permission` on the `agent.custom_tool_use` event: `"allow"` marks the first kind, `"ask"` the second, and deny the third.

```typescript
if (event.type === "agent.custom_tool_use") {
  if (event.evaluated_permission === "allow") {
    // execute, then send the result
  } else if (event.evaluated_permission === "ask") {
    // confirm first; execute only when approved
  }
  // denied: send nothing
}
```